Either an organization's own administrator or Anthropic can apply the HIPAA configuration to Claude Code (local mode) and Cowork (local mode). To find out which one did, read the `reason` on the matching activity from the Compliance API endpoint `GET /v1/compliance/activities`. An administrator's action shows as `"admin_opt_in"`, Anthropic's action shows as `"enabled_by_anthropic"`, and `"unspecified"` is also possible. The activity that holds this value has the type `org_hipaa_claude_code_cowork_restrictions_enabled`.